# Reference card: the IDs that link programmatic tool calling blocks

Two kinds of ID tie together a programmatic tool calling exchange on the Claude API. In this feature, Claude writes code in a code execution container and that code invokes your tools. It requires the code execution tool at version `code_execution_20260120` or later.

| Block | Written by | ID it carries |
| --- | --- | --- |
| `tool_use` | The API, when the code calls a tool | Its own `id`, plus `caller.tool_id` for the code execution call |
| `tool_result` | Your application, in a `user` message | `tool_use_id`, copied from the `tool_use` block's `id` |
| `code_execution_tool_result` | The API, when the code ends | `tool_use_id`, the `srvtoolu_...` ID of the code execution call |

A request from running code has four fields besides `type`: `id`, `name`, `input` and `caller`.

```json
{
  "type": "tool_use",
  "id": "toolu_abc123",
  "name": "query_database",
  "input": { "sql": "<sql>" },
  "caller": {
    "type": "code_execution_20260120",
    "tool_id": "srvtoolu_xyz789"
  }
}
```

The `tool_id` value identifies the `server_tool_use` block whose code made the request. Your answer uses `toolu_abc123` as its `tool_use_id`, not `srvtoolu_xyz789`. Its `content`, such as a JSON-encoded string of rows, goes to the paused code.

After every tool call has been answered and the script has finished, the `srvtoolu_xyz789` ID appears again as the `tool_use_id` of a `code_execution_tool_result` block. The `content` of that block is a `code_execution_result` object with `stdout`, `stderr`, `return_code` and `content`.

The same block type also reports one kind of error. When invalid parameters were passed to the code execution tool, the response contains a `code_execution_tool_result` error block whose `error_code` is `invalid_tool_input`.